**Authenticating a Plugin installation-setting write**

Before a script in a Claude Enterprise organization can change an organization-owned Plugin's installation setting, it has to present a credential that the Plugins API accepts. For the Set Plugin Installation Setting endpoint, that credential is an Admin API key, and the key must hold the scope named `write:plugins`. A curl request passes it in a header such as `Authorization: Bearer $ANTHROPIC_API_KEY`. Claude Platform (Claude Console) organizations and those with HIPAA readiness enabled are outside the Plugins API's availability.